**A colleague insists that cron-scheduled Claude agents only exist on Anthropic's own API. We were hoping to use them through a cloud provider. Is he right?**

He is not. Scheduled deployments, the Claude Managed Agents feature that starts agent sessions on a recurring cron schedule, are supported on three platforms:

- the Claude API
- Claude Platform on AWS
- Claude Models on Google Cloud (Anthropic managed)

The status is beta on each of the three, and it is beta for all models offered through the Managed Agents API. The required beta header is `managed-agents-2026-04-01`. A beta header gives access to experimental features and new model capabilities before they become part of the standard API.